**`defer_loading` with the computer use toolset**

`defer_loading` changes location when a Claude API integration migrates from `computer_20251124` or `computer_20250124` to `computer_toolset_20260801`. It is not supported directly on the toolset's `tools` entry. Move it into `configs`, the object that holds settings for individual member tools such as `zoom`. Every enabled member must carry the same `defer_loading` value. An integration that never set the option has nothing to move.